To learn how many hosts are active and up in a Datadog org, call `GET /api/v1/hosts/totals`. When the hosts themselves are needed rather than counts, the call is `GET /api/v1/hosts`, whose parameters are `filter`, `sort_field`, `sort_dir`, `start`, `count`, `from` and `include_muted_hosts_data`. Both calls appear in the Datadog API reference shipped with the `datadog-api` skill in Anthropic's claude-tag-plugins repository (datadog plugin), where `${DD_API}` stands for the org's API base URL, such as `https://api.datadoghq.com`.

```
curl -H "DD-API-KEY: ${DD_API_KEY}" \
     -H "DD-APPLICATION-KEY: ${DD_APP_KEY}" \
     "${DD_API}/api/v1/hosts/totals"
```